**Which IAM actions do I deny if a Claude Platform on AWS workspace should never hold files or batches at all? I'd like the full list so I don't miss one.**

Deny nine actions on the workspace ARN: the two creation actions, plus three more for files and four more for batches. Each takes the `aws-external-anthropic:` prefix. Blocking just `CreateFile` and `CreateBatchInference` would leave the other seven undenied.

```json
{
  "Version": "2012-10-17",
  "Statement": [
    {
      "Effect": "Deny",
      "Action": [
        "aws-external-anthropic:CreateFile",
        "aws-external-anthropic:GetFile",
        "aws-external-anthropic:ListFiles",
        "aws-external-anthropic:DeleteFile",
        "aws-external-anthropic:CreateBatchInference",
        "aws-external-anthropic:GetBatchInference",
        "aws-external-anthropic:ListBatchInferences",
        "aws-external-anthropic:CancelBatchInference",
        "aws-external-anthropic:DeleteBatchInference"
      ],
      "Resource": "arn:aws:aws-external-anthropic:us-west-2:123456789012:workspace/wrkspc_01AbCdEf23GhIj"
    }
  ]
}
```

Substitute your workspace's ARN, and pair this with an Allow policy, since a Deny-only policy grants nothing by itself.